**Plan: my directory submission was rejected, so I'll tweak the plugin, resubmit, and appeal the rejection if that fails too. Sound OK?**

That order forfeits the appeal. In Anthropic's directory, a rejected plugin submission has to be appealed before you edit the plugin or resubmit it. Do either one and that rejection can't be appealed anymore.

Decide first which path you want. If you believe the rejection was wrong, leave the plugin untouched, open it from **Submissions** in the developer portal at claude.ai/directory/manage, and select **Appeal this decision**. If you accept it, make your changes, push them, and select **Resubmit for review** on the **Review** tab, knowing that this rejection is then closed to appeal.